**Incident timeline: a shared mailbox is compromised (Claude Enterprise)**

This fictional timeline follows an administrator who uses the Admin API after learning that an outsider could read a team's email.

**09:10.** She signs one member out everywhere through the Admin API, a beta capability that ends the person's sessions without removing them from the organization. The request returns 503, meaning that a needed service was temporarily unavailable.

**09:15.** An owner downloads the audit log export in claude.ai and searches for `org_user_trusted_devices_revoked`. Nothing is there, as expected: the audit log holds completed sign-outs only.

**09:20.** The organization has the Compliance API, so she opens its Activity Feed. The interrupted request is listed with `completed` set to `false`.

**09:25.** She repeats the request, which returns 200. The event now appears in the audit log export under the same name that the **Sign out everywhere** action in claude.ai uses. The Activity Feed entry adds counts of the trusted devices and sessions that were ended.

**09:40.** Invitation emails may sit in the mailbox too. She calls `GET /v1/organizations/invites` with `statuses[]=pending`, because the unfiltered call would also return `accepted` and `expired` invites, most recent first. More states would take one more `statuses[]` each.

**09:45.** One pending invite went to the affected address, so she withdraws it with the Python SDK, and the emailed link stops working:

```python
client = anthropic.Anthropic()
client.organization.invites.delete("invite_01QrStUvWxYzAbCdEfGhIj")
```

Had the invite been accepted in the meantime, this call would have returned 400, and her next step would have been to remove the member. An expired invite also yields 400.